Brand.ai is a small professional services company based in North America that builds brand management software on the Claude Platform, using Anthropic's Claude models. Its platform takes static brand guidelines, the fixed documents that agencies traditionally produce to define how a brand should be presented, and turns them into dynamic "brand engines." Anthropic's customer case study on brand.ai describes the result as an AI-powered system that keeps a brand consistent across its touchpoints, meaning the many places and channels where a brand appears.